"Check what changes" is the opening step for turning on Enterprise Frontier Safeguards (EFS) in an already linked workspace, one tied to a single customer's user profile and not on Legacy zero data retention (Legacy ZDR). In it, the platform reads up on what turning on EFS changes. A second item applies when the workspace carries traffic: the platform also reviews when and where Access Transparency turns on. Attaching the bucket and any key comes afterward.